As a smoke test before wiring up a geography flashcard app, a Java developer wants the smallest program that sends one question to Claude on Amazon Bedrock and gets an answer back.

With `anthropic-java` and `anthropic-java-bedrock` at version 2.x in the build, the Anthropic Java SDK does it in three statements. Staying on 2.x matters because Claude Opus 4.6 doesn't support API version `2026-10-21` on Bedrock, which the latest SDK sends by default.

```java
import com.anthropic.bedrock.backends.BedrockBackend;

AnthropicClient client = AnthropicOkHttpClient.builder()
    .backend(BedrockBackend.fromEnv())
    .build();

MessageCreateParams params = MessageCreateParams.builder()
    .model("global.anthropic.claude-opus-4-6-v1")
    .maxTokens(1024L)
    .addUserMessage("What is the capital of France?")
    .build();

Message response = client.messages().create(params);
```

Passing `BedrockBackend.fromEnv()` to `.backend(...)` is what directs the client to Bedrock. The params object names the model, the token limit and the user message, and `client.messages().create(params)` sends the request. The reply is read from `response.content()`.